# Design note: what a Claude Code hook handler can assume at run time

A hook handler is the command, endpoint, MCP tool, prompt or agent that Claude Code runs when a hook event fires and its matcher matches. A team writing handlers should design around the following behavior.

**Concurrency.** Hooks that match the same event run in parallel, so one handler should not count on another having finished. A cap applies to prompt and agent hooks: with more than 12 of them matching, 12 run at once and the others begin as slots free up. Time in that queue isn't charged to a hook, since its `timeout` starts counting when the hook itself starts.

**Duplicates.** A handler defined identically in more than one settings file runs once. This merging doesn't extend to plugins or skills, whose copy of the same handler stays separate.

**Working directory.** Handlers run in the current directory and with Claude Code's environment. That directory can vanish, for instance when another shell deletes a worktree or temp directory mid-session. Command hooks then run from the first location in this list that still exists:

1. the directory the session started in
2. the project root
3. the home directory
4. the system temp directory

A warning in the debug log names the fallback that was used.

**Environment signals.** Two variables describe the kind of session.

| Variable | Value | When |
| :- | :- | :- |
| `$CLAUDE_CODE_REMOTE` | `"true"` | In remote web environments; not set in the local CLI |
| `$CLAUDE_CODE_BRIDGE_SESSION_ID` | The Remote Control session ID | In Claude Code v2.1.199 and later, while the local session has an active Remote Control connection |